Low effort, a 2048-token limit, no streaming and the Claude Haiku 5.5 model are the settings that Anthropic's Python ticket routing example uses to classify a support request. The effort level goes inside `output_config`, the model ID `claude-haiku-5-5` is stored in `DEFAULT_MODEL`, and the prompt with the ticket text, `classification_prompt`, is the only message. All of these are arguments to `client.messages.create`:

```python
DEFAULT_MODEL = "claude-haiku-5-5"
client = anthropic.Anthropic()

message = client.messages.create(
    model=DEFAULT_MODEL,
    max_tokens=2048,
    output_config={"effort": "low"},
    messages=[{"role": "user", "content": classification_prompt}],
    stream=False,
)
```